Common Room's `Me` object represents the currently authenticated user, and besides a user profile it returns that user's segments. The partner-built Common Room plugin's context guide describes this as a list of all segments that belong to the user, each given with its name and its segment ID. The list corresponds to the "My Segments" tab in the Common Room product.